**`scripts/slide_text.py` in the `pptx` skill**

`scripts/slide_text.py` is the text reader bundled with the `pptx` skill in Anthropic's anthropics/skills repository. It outputs markdown containing every slide's title, text, tables, chart data, picture alt text and speaker notes. Scatter and bubble charts are the exception: only their series names appear. Each slide gets its own block under a `<!-- Slide number: N -->` marker. The script accepts `.potx` template files as well as `.pptx` decks, and its path is relative to the skill's directory.

```
python scripts/slide_text.py deck.pptx
```